**Q: So every chunk of research reused in an initiating-coverage report gets its own chart, the risk write-up included, correct?**

Not the risk write-up. In Task 5 of the initiating-coverage skill (Anthropic's financial-services repository), eight of the nine sections reused from the Task 1 company research are paired with charts. The company description gets company overview charts, company history a timeline, and management bios an org chart if one is available. Products & services gets product portfolio charts, customers & go-to-market gets customer segmentation, industry overview gets market size evolution, competitive landscape gets competitive positioning, and the TAM (total addressable market) analysis gets TAM sizing charts. For the risk assessment, the instruction is different: use it verbatim and format it as the report's Investment Thesis & Risks section.